Two weeks into a reporting job at a hospital supply distributor, Diego has inherited an SAP HANA database with no documentation. He needs to find out what is in it first, and then understand how a particular view is built and what inputs a procedure expects.

Two capability categories of the SAP HANA CLI plugin for Claude Code match those two steps. Schema exploration lists what exists: tables, views, procedures, functions and schemas. Object inspection looks inside a single item, examining columns, view definitions and procedure parameters. With the plugin installed and his connection credentials configured, Diego can begin with a request taken from the plugin's Claude marketplace listing, "What tables exist in my HANA database?" From that inventory he can move on to the columns of the tables he cares about and the definition behind the view.